Inverted items, as the eval-audit-and-sweep audit checklist from Anthropic's "Picking the Right Model" workshop describes them, are individual eval items where a clearly weaker system outscores a clearly stronger one. When results are available, the checklist uses them as a smoke test. It holds that such items far more often reveal a task or grader bug, such as an ambiguous label, an over-rigid match or a leaked hint, than a genuine capability inversion. They make a good starting point for deciding where to look closely.